Once a month, a restaurant shift scheduling app on iPad builds the whole roster around dozens of availability notes. Its developer wants Claude to work harder on that one call, has already picked the highest reasoning level Apple names, and doesn't want to raise every other call.

Apple's Foundation Models framework stops its named reasoning levels at high. Claude for Foundation Models, the beta Swift package for the OS 27 betas, lets a single request go further: pass a custom reasoning level that names the Claude effort, either `.custom("xhigh")` or `.custom("max")`. The name maps directly to that Claude effort level, which must be one the model accepts.

Calls that send no effort get the model's default level from the Claude API, and that default differs by model. An effort pinned with `fixedEffort:` would take precedence over per-request hints like this one.